The `system_changed` result comes from cache diagnostics, the Claude API feature that compares a request with the one named in `diagnostics.previous_message_id`. It says the two `system` parameters are not the same. The typical culprit is a per-request value interpolated into the system prompt, such as a timestamp or a request ID. The repair has two halves: turn the system prompt into a constant whose bytes never vary, and carry the changing value in the `user` message that is about to be sent.